**Q: I've maintained libraries for years, and each has its own habits. How does the Anthropic Python SDK handle renames and behaviour changes, and when does it bump the major version?**

The CLAUDE.md in the anthropic-sdk-python repository asks contributors to keep old code working, in three ways:

- A rename or removal keeps an alias.
- A behaviour change that users could depend on waits for a deprecation cycle or the next major.
- New implicit behaviour ships with a way to turn it off.

A major version is rare, and it is a maintainer's call. A small change that is technically breaking doesn't warrant one. In that case the contributor describes the compatibility impact in the PR instead.